**Two questions to ask before running tunnel deploy commands**

Before deploying to a Claude Enterprise MCP tunnel, ask whether the change is a new release. If so, the release must be verified and prepared first, and "Upgrade to a new release" is where that work starts. Ask also whether you already have a research preview tunnel in claude.ai. You do if its page lacks a **Connect tokens** section or displays either a **Beta token** or a **Beta** badge, and in that case "Upgrading from research preview" comes first.